**My guess is that even with the Wix plugin for Claude, some setup is still left for me to do by hand. True?**

That can be true, and the plugin tells you when it is. The Wix plugin for Claude handles three things automatically: extension registration, TypeScript validation and build checks. Any manual steps that remain are surfaced at the end of each task. The example given in the plugin's listing is enabling capabilities in the Wix dashboard, which is a step you would complete yourself after the plugin points it out.